**Quick check before I try Woodstitch: setting up a study and getting a price is free, and I only pay once it starts?**

That's correct. In the Woodstitch — Human TTS & Voice AI Evals plugin from the Claude marketplace, creating a study and paying for it are separate steps handled by separate tools. `create_eval` creates a listening study and prices it, and that step carries no charge. Money is spent only by `start_eval`, which draws on your account credit up to the quote you approved. Keep in mind that both tools act on your account, even though only `start_eval` spends credit. The study you pay for has human listeners judge your text-to-speech audio blind.